**Runbook: smoke-testing a newly granted role**

Use these three calls after granting a predefined role for Claude Models on Google Cloud (Anthropic managed). Access there runs through Google Cloud IAM. Each route demands one permission from `claude.googleapis.com`, and a missing permission produces an HTTP 403 from Google Cloud.

**Step 1. List models.**

```
GET /v1/models
```

This needs `models.list`. Its companion `GET /v1/models/{model_id}` needs `models.get`. Claude Viewer (`roles/claude.viewer`), Claude User (`roles/claude.user`), and Claude Admin (`roles/claude.admin`) all include both. Success therefore does not tell the three roles apart. If the call is refused for lack of permission, confirm that the role was granted to this principal on the Google Cloud project.

**Step 2. Count tokens.**

```
POST /v1/messages/count_tokens
```

The permission is `messages.countTokens`. User and Admin have it, and Viewer does not, because token counting is outside the read-only `get` and `list` permissions.

**Step 3. Send a message.**

```
POST /v1/messages
```

The permission is `messages.create`, which is separate from the one in step 2. Viewer cannot send messages, so User is the smallest predefined role that passes.

**Expected IAM results.**

| Role | Step 1 | Step 2 | Step 3 |
| --- | --- | --- | --- |
| Viewer | Allowed | 403 | 403 |
| User | Allowed | Allowed | Allowed |
| Admin | Allowed | Allowed | Allowed |

**Limits of the test.** Three calls sample a small part of the 74 permissions and 118 routes, and they cannot distinguish User from Admin. Before extending the test to other routes, check feature support, because some routes might not be available to your organization.